**No skills in the listing does not mean no skills on the server**

A host application that receives zero entries, or only a few, when it asks an MCP server for its Agent Skills is forbidden from concluding that the server has none. The catalog might be very large, produced on demand, or impossible to enumerate for some other reason, and in those situations the server is allowed to answer with an empty or partial list. The Model Context Protocol's Skills Extension proposal, SEP-2640 (2026-04-23, Final, historical record), states the permission as a MAY and the prohibition as a MUST NOT, both for the `skills/list` method.